`169.254.169.254` is tested on port 80 by `wait-for-egress-rule`, the init container that keeps a Claude Code self-hosted runner pod on Kubernetes from starting until the egress rule for the self-hosted Agent Proxy (public beta) is active. The test expects no connection:

```bash
! connects 169.254.169.254 80
```

Your cloud's metadata control may leave that address answering. In that case, check two things first: that no credentials or token come back from it, and that the node's user data doesn't contain a secret. Remove the address's test from the init container only after both checks pass.